`macos/com.anthropic.claudecode.plist` is a template in the `examples/mdm` directory of the anthropics/claude-code repository for delivering Claude Code managed settings to macOS machines. It is used as a **Custom Settings** payload in either of two mobile device management (MDM) tools, Jamf or Iru (Kandji). Its preference domain is:

```
com.anthropic.claudecode
```

The file belongs to a set of community-maintained examples that may be unsupported or incorrect and are meant to be adjusted before use.